Someone on a Pro, Max, or Ultra plan who wants a new task to run only on their computer can't arrange that in Claude Cowork, where new sessions go to the cloud on every surface. The product to use instead is Claude Code in the desktop app. Its work happens locally, and the folders and history stay on that computer.